An independent event planner named Theo keeps a separate Claude workspace for each client: a wedding, a trade show, and a charity dinner. He has begun using Claude Duet and wants it involved in the trade show work, without handing it the other two.

Those workspaces are Claude projects, each with its own chat history and knowledge base, and Claude Duet can work with them. Theo decides which projects Claude Duet sees, so he can include the trade show and leave out the wedding and the dinner.

One limit depends on the project's version. Claude has classic projects and a new version of projects that is in beta and rolling out in stages. Claude Duet can't message classic projects. If Theo's trade show project is a classic one, Claude Duet won't be able to send messages to it.